Priya built a recipe-planning app with AI in one weekend. A month later she found several similar apps, all apparently built just as quickly, and she wondered what could set hers apart now that writing the code was no longer the slow part.

Claude Academy's course "AI Fluency for Builders" addresses this in Lesson 7, "Discernment for user experience". Its position is that when implementation is fast, the experience of using the product becomes the differentiator. Design literacy is therefore a core skill for builders. For Priya, that means learning to apply hierarchy, user flows, accessibility and feedback patterns when she specifies what AI should build, and learning to critique the designs it returns with feedback specific enough to act on.